Marcus is closing out a rollout report for a retailer that moved Claude Desktop from a cloud provider to Claude Enterprise. Every machine seems stuck on one last step, even for staff who never had a chat in the old setup.

In his organization, **Skill and plugin security scanning** is locked off for a reason other than HIPAA; zero data retention and customer-managed encryption keys are examples of such reasons. Under that condition, an entry in `history-import-status.json`, the per-user migration status file from Claude Desktop 4.16336.0 and later, stays `in_progress` with `skills` as the only step in `pending`. This holds even when the user's Claude (third-party) folder, where the cloud provider app kept its data, contains no chats or sessions.

Marcus counts these entries as finished, alongside those whose `state` is `complete` or `nothing_to_copy`.